**`role: "system"` messages get summarized like the rest**

A `role: "system"` message sent mid-conversation carries text instructions for Claude. On-demand compaction (Messages API beta `compact-2026-09-04`, select models) includes such a message in the summary when it falls inside the summarized range, along with the user and assistant messages around it. The returned `compaction` block then stands in for that whole range. From the moment the block replaces the message, its text instructions stop applying, and an instruction that still matters has to be stated again.